**Omitting the thinking option turns thinking off, doesn't it? And does caching change how often it kicks in?**

Omitting it leaves thinking at the model's default, which was not "off" in Anthropic's 20-issue triage job on the Messages API. With no thinking option set, Claude Sonnet 5.5 used thinking in 38% of requests across three sessions with the 5-minute prompt cache and no pauses. Claude Sonnet 5 used it in about a third of requests, and caching made no visible difference: 41 of 121 with caching off and 40 of 120 with it on. For comparison, Claude Opus 5.5 at its default `medium` effort used thinking in 79% of requests on that job.